`source.type`, found on each item of `limits` in a response from the Claude API's beta List Workspace Rate Limits endpoint, states where the item's `value` comes from. `"workspace"` means that a workspace-level override is stored and `value` is that override. `"organization"` means that no override is stored, so the organization's value applies. Items marked `"organization"` appear only when the request sets `include_inherited` to `true`, and for them `value` equals `org_limit`.